File data in session transcripts from Anthropic's Compliance API is text only. File names and text contents appear through tool-call inputs and outputs, and raw file bytes are never returned. For an image, PDF, or other binary or structured block, a local transcript (user's machine) substitutes a placeholder `text` block such as `[image content not shown]` with `truncated` set to `true`. A remote transcript (cloud) omits the block.